**Q: We're a Python shop. To send signed event webhooks from our MCP server, I assume we'd have to fork the Python SDK?**

No fork is needed. SEP-3415, the MCP Events extension proposal created 2026-10-05, listed `mcp-webhook-events` (https://github.com/s1980amber-commits/mcp-webhook-events) among its reference implementations. It works on top of the official MCP Python SDK without forking it. It adds `events/list`, which advertises a server's event types, `events/subscribe`, which registers an `https` callback URL, and signed webhook delivery. The SEP listed it as a server-side implementation. For server and client together with poll, push and webhook, it pointed to TypeScript SDK pull request #3209.